A "PDFs" count of just 1 appears on one row of `state-policy/STATES.md`, the fraud-detection skill's state Medicaid policy checklist in Anthropic's healthcare plugin. That state releases a single file of roughly 23 MB each quarter, with chapters as internal bookmarks instead of per-chapter links, and the curl command-line client can download it. The document is the Medicaid Provider Manual from MDHHS in Michigan.